**Q: I'd like to kick off a Managed Agents session on Claude Platform on AWS at the end of the day and let it work overnight with nobody touching it. Will it keep going until morning?**

Only up to 6 hours. On Claude Platform on AWS, a Managed Agents session can run autonomously, meaning with no user events arriving, for at most 6 hours. After that it needs reauthentication. To continue, send the session any event with the user role; no particular kind of user-role event is required.

For an overnight job that may exceed 6 hours, plan for your application to send a user-role event so the session can carry on. This limit is one of the three ways Managed Agents on Claude Platform on AWS differs from the first-party Claude API.